The Presentation Pass Prompt, part of the math-olympiad skill in Anthropic's claude-plugins-official repository, is pasted to a fresh subagent along with a verified proof. That subagent must not have discovery context, meaning knowledge of how the proof was found. The prompt begins by setting the role: "Your job is not to check it — it is correct. Your job is to find the cleanest presentation." It then explains that a proof should almost never be read in the order it was discovered in.